# Anatomy of a Legal-Clinic Practice-Area Guide

The legal-clinic plugin in Anthropic's claude-for-legal repository serves law school clinics, where students supervised by clinical professors provide free legal services. Its `build-guide` skill, run as `/legal-clinic:build-guide`, interviews the supervising attorney and produces a practice-area guide: a markdown file that configures how the student-facing skills behave for one kind of case, such as immigration or housing.

The guide is saved here, and the `guides/` directory is created if it doesn't already exist:

```
~/.claude/plugins/config/claude-for-legal/legal-clinic/guides/<practice-area>.md
```

This file is the skill's output. The conversation with the supervisor serves as the interview, and the written guide is the artifact.

A header records the date of the last update and the supervising attorney's name, which comes from CLAUDE.md. Five sections follow: Intake, Pedagogy posture, Review gates, Cross-plugin checks, and Local rules and jurisdiction.

**Intake** holds four lists. The questions to ask supplement or replace the generic defaults. Red flags are items to surface in the intake summary if they are present. Good-fit criteria describe cases the clinic takes, and refer-out criteria describe cases it does not take.

**Cross-plugin checks** covers skills from other plugins that students may use under supervision. It is a three-column table:

```markdown
| Skill | When students use it | Supervision wrapper |
|---|---|---|
| [plugin:skill] | [situation] | [wrapper] |
```

**Local rules and jurisdiction** names the courts, drawn from CLAUDE.md or added for the practice area, and lists pointers to local rules and forms specific to that practice area.

The other two sections set how much work the skills do compared with the student (Pedagogy posture) and which work product the supervisor reviews (Review gates).